The Message Batches API supports up to 300k output tokens when a request carries this beta header:

```
output-300k-2026-03-24
```

Nine models qualify: Claude Opus 5.5, Claude Opus 5, Claude Opus 4.8, Claude Opus 4.7, Claude Opus 4.6, Claude Sonnet 5.5, Claude Sonnet 5, Claude Sonnet 4.6 and Claude Haiku 5.5. Claude Opus 4.5 is not one of them, and its max output on the synchronous Messages API is 64K tokens.